Holding an ID that starts with `chan_` decides where you can filter with it in the Claude Enterprise Analytics API. Such an ID belongs to the new projects experience. Sent to the project filter on user activity, which is limited to classic projects, it produces a 400 error. The place that accepts it, and accepts nothing else, is the `project_id` filter on `/v1/organizations/analytics/projects`, an endpoint whose query parameters match those of the classic project usage endpoint.